**A colleague's Claude Desktop SSH session died overnight, and I found "nobody has used this helper" in a log on the host. Did something crash?**

That line points to the time limit, not a crash. When a Linux host has an unattended time limit in `/etc/claude-desktop-ssh/settings.json`, a remote server stops and ends its Claude Code engines once no Claude Desktop has been connected for that long. `nobody has used this helper` in the remote server's log means the limit is what ended that remote server.

Where you find it depends on timing. The log is `~/.claude/remote/run/*/remote-server.log` in the SSH user's home, but after a reconnection you should look for the line in `remote-server.log.old`. The limit requires Claude Desktop 6.6395.0 or later on each connecting device.